**We don't have time to build an eval. Is it safe to choose between two Claude models purely from the rankings in "Optimizing for cost and intelligence"?**

Anthropic advises against relying on them alone. Many benchmarks behind those comparisons are public, which means the models might have met the tasks during training. Such exposure can push scores up and alter costs, and the size of the effect can vary from one model to another and from one setting to another. A gap between two models on a public benchmark may therefore be wider or narrower on your workload.

Use the published comparisons to decide which models and effort levels are worth trying, then confirm the choice on tasks taken from your own application.